In a stargazing planner for amateur astronomers, requests to Claude are built from a typed object whose serializer writes every unset field as `null`. The developer blanks the instructions and tool list for follow-up turns, since the server already has them, and still gets a 400.

The app relies on message threads, a beta Messages API feature enabled with the header `message-threads-2026-08-12`. On a continue request, `system` and `tools` must be absent. Sending either one is a 400, and `null` counts as sending it. This fragment fails:

```json
"system": null,
"thread": {"type": "continue", "previous_message_id": "<previous response id>"}
```

Configuring the serializer to drop those two keys solves it. The values should stay in the app, however. When a thread can't be continued, the recovery is a replay, a new request with `"thread": {"type": "create"}` and the full conversation, and that request sends `system` and `tools` again.